**Forum answer: "I put a blocklist on search. Why does my agent still fetch from that host?"**

*The question.* A developer moved from the Messages API to Claude Managed Agents, set `blocked_domains` on `web_search`, and runs the agent in a self-hosted environment. `web_fetch` still retrieves pages from `ads.example.com`.

*The answer.* Nothing in this setup told `web_fetch` to avoid that host. Domain lists are per tool: the one attached to `web_search` has no effect on `web_fetch`. Give the fetch entry a list too:

```python
tools = [{
    "type": "agent_toolset_20260401",
    "configs": [
        {"name": "web_search", "blocked_domains": ["ads.example.com"]},
        {"name": "web_fetch", "blocked_domains": ["ads.example.com"]},
    ],
}]
```

The two entries need not match. You could keep the blocklist on search and switch fetch to `allowed_domains`, which confines it to the hosts you name, whereas `blocked_domains` only shuts out the hosts you name. What you cannot do is put both fields on one entry.

Your environment will not catch the gap. Both web tools run on Anthropic's servers, outside the sandbox, so a self-hosted environment sets no bound on them. The same is true of `unrestricted` networking. An environment affects these tools only when it is a cloud environment with `limited` networking, and then it does so through its `allowed_hosts` list.

Since you came from the Messages API, note what carried over. The field names are identical. The placement changed: there you set them on the `web_search` or `web_fetch` tool in the request, and in Managed Agents (beta header `managed-agents-2026-04-01`) they belong to the agent toolset. Count your entries before copying a long list across, because Managed Agents accepts at most 64 domains in each one.